**Specification: a thinking-spend dashboard for agents on Claude Platform**

**Purpose.** The dashboard shows how much of each agent run goes to thinking, the reasoning Claude does before answering. The agents stream their responses and run in tool loops.

**Scope.** Any platform where thinking is stable can be a deployment target: the Claude API, Amazon Bedrock (bedrock-runtime included), Claude Platform on AWS, Claude Models on Google Cloud (Anthropic managed or Google managed), and Microsoft Foundry. The feature is eligible for zero data retention (ZDR), subject to restrictions for Covered Models.

**Requirement 1: thinking share.** Plot `usage.output_tokens_details.thinking_tokens` as a fraction of `usage.output_tokens`, since the first is a portion of the second. A response with `"output_tokens": 505` and `"thinking_tokens": 163` plots at about 32%.

**Requirement 2: collection time.** Record the share only after a stream ends. `output_tokens_details` comes in the final `message_delta` event and in no other, so a live thinking gauge built on this field isn't possible.

**Requirement 3: a separate panel for other model calls.** Neither field includes compaction summaries, advisor calls, or attempts that preceded a server-side fallback. Read those from the entries of `usage.iterations`. The panel has no thinking column, because these entries don't report a thinking count.

**Requirement 4: label limits accurately.** Agents may set a task budget, which tells Claude how many tokens the whole loop has so that it can pace the task. Draw it as a line labeled "target". Use the label "hard limit" only for `max_tokens`, which applies to one request at a time.